**Goal: cheaper or faster, same quality. Which knobs matter most?**

For a hillclimb on a Claude app with a cost or latency goal, model choice and API parameters are usually the biggest levers. The parameters in question are `effort`, `max_tokens` and caching. Decide for each one, explicitly and before the loop starts, whether it is in scope or out, because the agreed scope defines what `/claude-api hillclimb` edits each round.

The goal is recorded in `_state.json` so that a resumed session doesn't silently revert to climbing the score. For a cost goal that holds accuracy:

```json
"goal": {"target": "cost_usd", "direction": "lower", "hold": ["accuracy"]}
```

Every other recorded metric becomes a guardrail that must not regress outside noise.